Walking through his hardware store's back room, Samuel passes shelves that look the same as they did months ago. He wants to know how much money is parked there.

The inventory-planner skill in Anthropic's Small Business plugin puts zero-velocity and very slow items on a separate list, where they are never reorder candidates. It uses three categories:

- **Zero velocity:** no units sold in 28 days, reported as a slow mover with the cash tied up in it.
- **Overstock:** more than 120 days of cover (how long stock lasts at its sales rate), reported as excess units and dollars.
- **Dead stock:** no movement in 90 days, with clearing, bundling or discounting suggested.

Claude totals the cash sitting in these items. The skill describes that figure as usually the most surprising number in the whole report and often the most useful one.